**The desktop app's third-party inference configuration**

The third-party inference configuration is where the desktop app reads its gateway routing during a Claude Code LLM gateway rollout. It is a file of its own and needs its own delivery. An administrator who pushes Claude Code managed settings containing `ANTHROPIC_BASE_URL`, the gateway address, also deploys the third-party inference configuration through MDM, alongside those managed settings, so that desktop sessions go through the gateway too.